A faculty member redesigning a course, an instructional designer producing learning materials, or an education leader thinking about teaching practice may want a structured way to work with AI. Claude Academy serves this audience with a course that applies the 4D AI Fluency framework (Delegation, Description, Discernment, Diligence) to those three areas of educational work. Its title is "AI Fluency for educators".